`display` is one of two keys that Anthropic's Python streaming example places in the `thinking` parameter of a Claude API request. The other key is `type`. Giving `display` the value `"summarized"` requests a summary of Claude's thinking, and the example combines it with adaptive thinking on Claude Opus 5.6:

```python
with client.messages.stream(
    model="claude-opus-5-6",
    max_tokens=16000,
    thinking={"type": "adaptive", "display": "summarized"},
    messages=[{"role": "user", "content": prompt}],
) as stream:
```

Here `client` is an `anthropic.Anthropic()` instance and `prompt` holds the user's question.